Asking `claude-opus-5-6` to "Open example.com" is the task in Anthropic's Python example of driving the beta browser toolset with no tool runner. That sentence is the first user message in `messages`. Each request names the model, caps output with `max_tokens=1024`, and offers the driver `browser` as a tool:

```python
response = client.beta.messages.create(
    model="claude-opus-5-6",
    max_tokens=1024,
    tools=[browser],
    messages=messages,
)
```

The method sits under `client.beta`, where `client` is the SDK's Anthropic client, so the example's requests use the beta Messages API.